Not everything an agent needs lives in its sandbox. It may have to look something up online, pull the content behind a URL, or call tools that an external provider supplies. Anthropic's beta harness, Claude Managed Agents, covers the first two needs with web search and fetch, whose reach can be narrowed by an optional allowlist or blocklist of domains. For the third need, connecting to external tool providers, it supports MCP servers.